To get Security posture changes into a SIEM (security information and event management system) as events, you poll for them at regular intervals. Before the first poll, obtain a key whose coverage includes your organization and whose scope is either `read:org_audit` or `read:compliance_activities`; one of them is enough. That credential is a Compliance Access Key, and the place you read the activities from is the Activity Feed of the Compliance API.